A gaming community's moderation bot reviews messages around the clock, with seconds between requests. Its developer added a timer that sends a dummy call with the moderation rules to keep responses fast, and wonders whether it helps.

It does not. The dummy call is a pre-warm of the Claude prompt cache: a `max_tokens: 0` request that stores the prefix marked with `cache_control` ahead of real traffic. Pre-warming should be skipped when traffic is continuous, meaning requests arrive no more than the TTL apart. The TTL is the cache entry's time to live, 5 minutes for the default cache. Under such traffic the first real request warms the cache, and every later request hits it. A separate warm call is then a pure extra write. The bot's developer can remove the timer and leave the `cache_control` marker on the rules in the real Claude API requests.